**Per-wallet reallocation and the loan queue in TRES Finance**

Per-wallet reallocation in TRES Finance is a two-phase process that goes from a unified inventory to a per-wallet split. The tres-cost-basis skill of the TRES Finance plugin for Claude Code describes it as an internal backend operation triggered by org settings and not directly callable via API. The loan queue, which is TRES Finance's short position tracking, is configured at the org-settings level and computed automatically. The skill states that no direct API exists to view or manipulate it.